**Briefing for a legal team adopting regulatory-legal**

**Subject.** The Regulatory Counsel Plugin, regulatory-legal, from Anthropic's claude-for-legal repository on GitHub.

**Who does what.** The plugin is designed around three roles. Watchlist maintenance, gap triage and policy update coordination belong to compliance or regulatory counsel. Privacy or product counsel are on the receiving end of filtered alerts that concern their area. Material gaps with deadlines escalate to the GC, the general counsel.

**What arrives without being requested.** The plugin distinguishes skills that run when invoked from agents that run on a schedule. Its scheduled agent, reg-change-monitor, watches regulatory feeds and posts a digest. The default cadence is weekly, or daily if the regulatory environment is active. The agent filters items using the materiality threshold, which is the team's standard for what matters as learned during the cold-start setup, and it flags changes against the team's policy library.

**How a policy fix is proposed.** When a gap needs closing, counsel can invoke:

```
/regulatory-legal:policy-redraft
```

This skill returns a marked-up redraft as a proposal. The team should treat it as a first draft for internal review, since the skill does not edit the underlying documents directly.

**What it connects to.** Two general connectors ship in `.mcp.json`. The Slack connector searches messages, reads channels and finds discussions, and the Google Drive connector searches, reads and fetches documents. Further connectors for regulatory feeds can be added when partner URLs are available. The fallback is direct regulator RSS or email.